Marco runs a bicycle repair shop and wants to tell forty customers, three weeks from now, that spring tune-up slots are open. Some of them have asked not to be messaged.

The Sent connector for Claude handles this kind of send. It delivers template messages to one recipient or to many, and Marco can pick the channel himself (SMS, WhatsApp or RCS) or let smart routing choose it. Sends can be scheduled up to 30 days ahead, so a date three weeks out is within range, while one six weeks out is not. Recipients who have opted out are blocked automatically. The Sent listing also states that messages go to real recipients, so a send that Marco requests through Claude reaches actual phones.